`client.beta.sessions.events.list` returns the event log of a Claude Managed Agents session (beta), and for a session paused by its budget (`budget_reached`) that log shows how far the agent got. Events of type `agent.tool_use` are the tool calls it made, and `agent.message` events are what it wrote to the user. The message list can be empty, since an agent still researching may not have narrated anything. The Claude Cookbook budget example logged 11 tool calls and no message. In Python:

```python
BETAS = ["managed-agents-2026-04-01"]
events = list(client.beta.sessions.events.list(session.id, limit=1000, betas=BETAS))
tool_calls = [ev for ev in events if ev.type == "agent.tool_use"]
messages = [ev for ev in events if ev.type == "agent.message"]
```